**Q: I tried to quit Claude Code and got a "Background work is running" dialog. I'm new to this. What should I pick?**

That dialog appears when you exit while some kinds of background work, such as subagents or workflows, are still running. It warns you that the work stops if you leave.

To keep the conversation alive, choose `Move to background and exit`. Claude Code backgrounds the session the same way the `/background` command does and returns you to your shell. Backgrounded subagents can carry over, while a running dynamic workflow continues only when Claude relaunches it there. You can find the session afterward in agent view (`claude agents`, research preview). If the option is missing from the dialog, agent view may be turned off, because it isn't shown in that case.